**`allowedHosts`, `AllowedHosts` and the other SDK spellings**

`allowedHosts` is the Java and PHP name for `allowed_hosts`, a field that a self-hosted Claude Managed Agents server checks on environment variable credentials. The checked fields are written as follows:

| Field | Java, PHP | C#, Go |
|---|---|---|
| `networking` | `networking` | `Networking` |
| `allowed_hosts` | `allowedHosts` | `AllowedHosts` |
| `injection_location` | `injectionLocation` | `InjectionLocation` |

The server's rules, a `limited` network type and required header injection, hold under every spelling.